An approval record in Claude for Manufacturing notes who released a quote, who confirmed a model at Gate 3, or who chose a supplier. According to the plugin's `approval-gates.md`, the record names the person who said yes, and if they have not given their name, the skill asks for it in the same turn. The name is never taken from the session account, an email address or git config. When the person declines to give a name, the record says `not given`.